`streamStreaming(session.id())`, on `client.beta().sessions().events()` in the Java SDK, opens the SSE (server-sent events) stream of a Claude Managed Agents session. That stream carries only events that occur once it is open. Calling it after the user message has been sent is a pitfall: whatever occurred in between is missed on the stream. The stream-first order puts the send inside the open stream:

```java
try (var stream = client.beta().sessions().events().streamStreaming(session.id())) {
    client.beta().sessions().events().send(session.id(), EventSendParams.builder()
        .addEvent(BetaManagedAgentsUserMessageEventParams.builder()
            .addTextContent("Summarize the repo README")
            .build())
        .build());
    // consume events here
}
```